Students in an online history course chat with a Claude-powered tutor about twentieth-century wars. When a question is refused, the developer's patch resends that single message to a backup model and then returns to the original model on the next turn. The conversation bounces between the two, and the code has grown tangled.

A cleaner shape appears in the Claude Platform example "Retrying a refused request on another model", which has three parts. Your own code detects the refusal, meaning that it notices the model declined the request. It then sends the request to a second model. Finally, it keeps the conversation there, so later turns also go to the second model. The patch already does the first two parts and misses the third. For the tutor, the fix is to remember per conversation that a switch occurred and to route the student's following messages to the second model.